**`desktop_extension_deleted` (Claude Compliance API)**

`desktop_extension_deleted` is the activity that `GET /v1/compliance/activities` in the Claude Compliance API returns when a desktop extension is deleted. It covers two cases: a global deletion by an admin and an org-scoped deletion by an org owner. The `extension_id` field gives the DXT extension ID. An optional `version` field names the specific version that was deleted, and it is null when all versions were deleted.